**Q: Reviewing a PR that ports our multi-turn assistant from Claude Haiku 4.5 to Claude Haiku 5.5. Anything subtle about thinking blocks I should look for?**

Check two things. First, look for code that expects readable reasoning. Claude Haiku 5.5 omits thinking text from responses by default, and setting `display: "summarized"` is how you see summaries of it.

Second, look for code that modifies conversation history. Claude Haiku 5.5 has preserved thinking: if you replay thinking blocks (send them back in later requests) and have edited earlier turns, those replayed blocks are invalidated. This is a breaking change for code written for Claude Haiku 4.5. A step that corrects a typo in an old user message, or rewords a past turn before resending, is the sort of edit to flag in the PR.